The same email address appears three times in Monday's export, and a developer at a genealogy website suspects a bug. She is about to add a step that keeps the first row per person and discards the rest.

Nothing is broken, and that filter would throw away real usage. In the Claude Code Analytics API, an actor is a user or an API key, and each record covers one actor with one combination of four values: `terminal_type`, `customer_type`, `subscription_type` and `is_remote`. An actor can therefore have several records for the day given in `starting_at`.

For example, someone who worked in `vscode` in the morning and in `tmux` after lunch has two `terminal_type` values and so gets separate records. A remote session has `is_remote` set to `true` and is recorded apart from local ones. To get a person's daily totals, she should add up all of that actor's records.